**`wrong_platform`, `wrong_workspace`, `wrong_organization`: where a token belongs**

`wrong_platform`, `wrong_workspace` and `wrong_organization` are fallback credit (beta) reasons meaning that the token was issued somewhere other than where the retry was sent; the fix is to retry from where the refusal came. On the Claude API and Microsoft Foundry, a token belongs to the organization and workspace that got the refusal. On Amazon Bedrock and Claude Models on Google Cloud (Google managed), which have no workspaces, it belongs to the caller identity and redeems only on the platform that issued it.